Models that support `computer_toolset_20260801`, the Claude API computer use toolset, all use the high-resolution image tier that Claude Opus 4.7 and later models share. A screenshot for them may measure up to 2,576 pixels on the long edge and up to 4,784 visual tokens, which is approximately 3.75 megapixels. Visual tokens are counted as `⌈width / 28⌉ × ⌈height / 28⌉`. A 1280x720 capture, for instance, comes to 46 × 26 = 1,196 visual tokens. Size screenshots for these models against the visual-token limit and not against a pixel total.